A traveler reopens a trip-planning chat, and the app that Diego built tries to pick up from the last reply it saved. The call returns HTTP 404, although the URL is the same one that every other conversation uses.

Diego's app continues conversations as Threads on the Claude Messages API (`POST /v1/messages`), where `previous_message_id` names the response to continue from. Here `error.details.error_code` is `thread_not_found`: no usable Thread state was found for that `previous_message_id`.

The fix is to start a new Thread by replaying the full conversation in `messages` with `thread: {"type": "create"}`:

```json
{
  "model": "claude-opus-5-5",
  "max_tokens": 1024,
  "thread": {"type": "create"},
  "messages": [
    {"role": "user", "content": "Plan three days in Lisbon."},
    {"role": "assistant", "content": "Day one starts in Alfama."},
    {"role": "user", "content": "Add a day trip."}
  ]
}
```

Replaying needs every earlier turn, so Diego's app keeps its own copy of the conversation.